**`BetaManagedAgentsFileResourceParams`: one plain string, one wrapped string**

The two fields set on `anthropic.BetaManagedAgentsFileResourceParams` are written differently. `FileID` takes the uploaded file's ID directly as a string, while `MountPath` is wrapped with `anthropic.String`. Together they describe a file mounted into a Claude Managed Agents session. When creating the session with the Go SDK's beta API, a pointer to the struct fills the `OfFile` variant of an `anthropic.BetaSessionNewParamsResourceUnion` inside `Resources`.

```go
Resources: []anthropic.BetaSessionNewParamsResourceUnion{{
    OfFile: &anthropic.BetaManagedAgentsFileResourceParams{
        FileID:    file.ID,
        MountPath: anthropic.String("/data.csv"),
    },
}},
```